The exposed-key case comes last when a Tunnels API key could be exposed together with a cluster, a host or an Owner's account. This ordering holds for a Claude Enterprise research preview MCP tunnel whose page says "Use connect tokens for this tunnel" or shows a **Beta token**:

1. An Owner revokes each active Tunnels API key.
2. You respond to a compromised MCP tunnel.
3. You follow the key case: treat each tunnel's Beta token as exposed, apply the beta tunnel steps (which archive permanently) to tunnels marked "This is a beta tunnel", then check each tunnel.